**Troubleshooting: the AI failed at a job you gave it**

*Symptom.* A scientist asks an AI to turn this week's measurements of how cells responded to a drug into one slide for lab meeting. The slide is wrong, and it is unclear where the mistake entered.

*Method.* AI Fluency for Scientists (beta), a course on Claude Academy, recommends splitting a failed job into steps to find where something went wrong. Name each step's inputs, process and outputs, and how you would check it. Then work on one step at a time. The slide job has four steps to examine:

- **Cleaning the data.** Background readings are subtracted from the raw measurements and failed samples are removed, which yields a clean table and a list of removed samples.
- **Running the statistics.** Each dose of the drug is compared with the untreated cells, which yields test results.
- **Making the figure.** The data are plotted and the significant differences are marked.
- **Drafting the slide.** A title, the figure and three lines of text are put together.

*If the lab cannot tell what was excluded.* Confirm that the list of removed samples from the cleaning step reached the drafting step. It is passed there so that the lab can see what was left out.

*If the answer is generic.* The course notes that AIs tend to give generic answers unless they have context about your work. It teaches how to give an AI your research, methods and goals, and how to make that context persist between sessions.

*Before sharing.* Treat the final slide as a draft, and read it yourself before anyone else sees it.